At a hotel group, an administrator updates the concierge plugin by hand after each change, and the platform team wants their CI system to do it instead. They also hope to patch a front-desk manager's personal plugin the same way.

For the concierge plugin, the Claude Enterprise Plugins API offers `POST /v1/organizations/plugins/{plugin_id}/versions`. It adds a version and returns the version object, using an Enterprise Admin API key with the `write:plugins` scope.

The endpoint has two limits. The plugin must be owned by the organization, so the manager's member-owned plugin returns `403`. The plugin must also be in a `manual` marketplace. A plugin in a marketplace synchronized from Git returns `400`, and the way to update it is to change the repository. If the concierge plugin is organization-owned and in a `manual` marketplace, CI can publish to it directly.